**I printed every fingerprint, so my CA list is complete, right?**

*All installs of our Claude Enterprise MCP tunnel are covered. About to send the list to the Owner.*

Not necessarily. The tunnel's proxy can use an old certificate authority (CA) that the fingerprint command doesn't print, so the printed values alone may leave out a CA that is still legitimately in play.

Before the comparison with **Certificates** on the tunnel's page, there's another step, which the Owner helps with: add any other CA that a proxy might still serve. Think about CA replacements that failed or never finished, lost CAs, returns to an old CA, and installs that print nothing or print a fingerprint that the Owner can't find under **Certificates**.